**Does blocking a server's tools affect only one plugin?**

*Two plugins in our Claude Desktop on 3P setup each declare an MCP server with the same name. If I set `"blocked"` for that name, I figured it hits only the plugin I had in mind. Yes?*

No. The `"ask"` and `"blocked"` tool permissions apply to every plugin's server of that name, so both plugins are affected. You can set them by adding the server by name to `orgPluginSettings`, or through a `managedMcpServers` entry with `"transport": "policy-only"`. A regular `managedMcpServers` entry can set `"ask"` and `"blocked"` too, provided that it matches a plugin's server by URL or by name.